A recruiting assistant's backend sees a thread go idle and must decide whether to ask a recruiter for input or mark the work finished.

With async tools in Claude Managed Agents (beta), where the agent's scripts make its calls, the stop reason separates these cases. A thread goes idle with `requires_action` when a call waits on the developer and nothing else can continue without an answer. The `stop_reason.event_ids` array names every call that waits at that moment, so the backend should go through all the entries and not just the first.

A thread goes idle with `end_turn` when the agent waits with no script open and nothing left to read. It also does so when the developer interrupts the agent, so the backend should account for its own interrupts before treating `end_turn` as completed work.